# Walkthrough: following one thread to its pause over raw HTTP

Some services call Claude Managed Agents without an SDK. This walkthrough follows a single subagent thread in a multiagent session that has a budget. A thread is one agent's isolated event stream. The feature is in beta under the `managed-agents-2026-04-01` header, which the SDK sets automatically on `client.beta.sessions.*` calls.

**Step 1: read what already happened.**

```
GET /v1/sessions/{sid}/threads/{tid}/events
```

The Python SDK equivalent is `client.beta.sessions.threads.events.list(thread_id, session_id=...)`.

**Step 2: follow new events.**

```
GET /v1/sessions/{sid}/threads/{tid}/stream
```

In Python this is `client.beta.sessions.threads.events.stream(thread_id, session_id=...)`.

**Step 3: leave the loop at the right event.** A drain loop on a per-thread stream should end at `session.thread_status_idle`. That event includes `session_thread_id`, `agent_name` and `stop_reason`. Examine `stop_reason` just as you would on the session-level `session.status_idle`, since the shape is the same. In this example it reports `budget_reached`. The budget is one cap shared by all threads, and threads pause independently, so a sibling thread may still be finishing an in-flight request.

**Step 4: judge spending from the session.** It is tempting to add up each thread's `usage.list_cost` and compare the sum with the budget. That sum will not match the session total for two reasons: the session figure adds session running time, and each figure is rounded on its own. A gap between the two is expected and does not signal a missing thread. Read the session-level `usage.list_cost`, which is authoritative, before deciding whether to raise or remove the budget.